Calling Claude through Microsoft Foundry does not hide your Azure account from Anthropic. With every call, Microsoft supplies Anthropic with values that point to the account, among them your tenant, your subscription, and the Foundry resource that received the call. This happens whether the deployment is Hosted on Azure or Hosted on Anthropic. These values are known as account identifiers, and they come to Anthropic from Microsoft.